Connecting an AI model to many different tools and data sources is a job for a single common interface, much as a USB-C port serves many devices. The open protocol that fills this role is Model Context Protocol, or MCP. It standardizes the way applications supply context to LLMs, letting AI systems access outside resources uniformly and maintain consistent context from one interaction to another. Its documentation is at https://modelcontextprotocol.io/.